# Decision guide: should you run a Claude Code MCP task again?

An MCP task is a job that an MCP server keeps running after it answers a tool call. A missing result doesn't always mean the job failed, so match what you see to a row before you start it again.

| What you see | State of the job | Next step |
| - | - | - |
| No result yet in a cloud session or claude.ai chat | Not yet reported | Send a message so Claude Code checks the task again |
| Claude reports that the task was cancelled because it asked you a question | Cancelled | Start it again from an interactive terminal session, since you can't answer in that session or chat |
| Claude reports that tracking stopped after failed status checks | Can still be running | Ask Claude to check again, then to find the outcome with the server's other tools if no result follows |
| Claude reports that the server no longer knows the task | Result may be lost | Have Claude find the outcome with the server's other tools before any rerun |
| Claude reports the seven-day tracking limit | Can still be running | In a cloud session, ask Claude to check again. In a chat, ask it to find the outcome with the server's other tools |
| A transcript line ends in `outcome unknown.` | Claude Code stopped following it | Learn from the server what was done first, because a second call may repeat the work |

The four reports from Claude apply to cloud sessions and claude.ai chats. Only the cancelled-question case goes straight to a restart.

Having walked away is no reason to rerun. You can leave a cloud session or chat while a task runs, and Claude usually picks up the result unprompted when the task completes or fails, even in a session that stopped for inactivity.